**Q: My company manages apartment buildings through Chameleon Admin, and a colleague mentioned there's a Claude add-on for it. Can Claude actually change things in our setup, or just look?**

It can only look. The add-on is Chameleon Control, a plugin listed in the Claude marketplace, and it is read-only. With it, you ask Claude about the buildings, apartments and controllers that you manage in Chameleon Admin, and Claude answers those questions without modifying anything there. The listing describes the plugin in these words: "ask about the buildings, apartments and controllers you manage in Chameleon Admin." One eligibility condition applies as well. Chameleon Control is for Chameleon customers in the European Union, so check that your company falls into that group before you plan to use it.